`GET /v1/organizations/spend_limits/{id}` in the Claude Enterprise Spend Limits API returns a configured spend-limit row. On that row, an `amount` of `null` says only that no numeric spend limit is set. It does not reveal whether a member is unlimited or confined to their plan's included usage. For that answer, read the member's effective row from `GET /v1/organizations/spend_limits/effective`, where `null` means unlimited and `"0"` means included usage only.